**Decision guide: where to get Claude API token counts**

Token usage is available from OpenTelemetry spans (the individual steps of a trace) and from the Usage and Cost Analytics API. The choice depends on the question and on which tracing is set up.

**The request has API spans.** Add up `gen_ai.usage.input_tokens` and `gen_ai.usage.output_tokens` on three span names: `anthropic.model_request`, `anthropic.compaction`, and `anthropic.session.outcome_evaluation`. Other spans of the request can repeat the same tokens, so leave them out.

**The request has only Anthropic SDK spans.** Take those two attributes from the `anthropic.messages.create` span whose kind is `CLIENT`. Where the API has compacted the request's context, include `anthropic.usage.compaction.input_tokens` and `anthropic.usage.compaction.output_tokens` from that span too. This path applies only to requests that lack API spans.

Two rules hold on both paths. Prompt cache reads and writes are part of the input figure already, so the cache attributes stay out of the sum. Spans may also be delivered more than once, as with a retried delivery, so a platform that keeps duplicates needs each span counted a single time by trace ID and span ID.

**You need to see requests that were never traced.** Spans can't provide that. They are delivered on a best-effort basis, and any caller that turns off the sampled flag in its `traceparent` header leaves that request's spans out. The Usage and Cost Analytics API also counts requests with no spans, typically within 4 hours.

**You want usage per key.** Group by `api_key_id` in the Usage and Cost Analytics API to follow each Developer API key, for example to spot one that has leaked.